**I half expected a JSON dump of the day's record in the morning pulse reply, but I only got one line. How is the record supposed to be shown?**

One line is what the morning-plant-pulse skill in Anthropic's Claude for Manufacturing plugin asks for. It tells Claude to give the day's record from `day_records.json` a single line in the reply, containing the key, `data_complete`, the gap, and whether the record was stored. On the Operations page, and in a reply that prints the page in full, the record appears as the field and value table that `shared/replies.md` asks for. Values are plain, as in `data_complete | false`. The skill says the record is never shown as a YAML or JSON block.